Reusing an object name fails for most of what Anthropic's transcripts and review roles write into a Claude Platform customer's Enterprise Frontier Safeguards (EFS) S3 bucket. If a transcript, a `transcripts/test-setup/*` probe, a review summary or a review notice targets a name that is taken, S3 rejects the write. Review cases differ, because writes under `review-cases/*` are granted without this requirement. The mechanism is a `Null` policy condition that sets `s3:if-none-match` to `"false"`, which obliges each covered write to carry `If-None-Match`.